A Claude Tag cost report can contain spend that was billed to individual seats. When a Slack member who has connected a Claude account sends Claude a one-to-one DM, the cost lands on that sender's seat, but reporting still counts it as Claude's usage in Slack, next to channel work and DMs from members with no connected account. All of these appear when a Claude Enterprise organization narrows the Analytics API's beta cost endpoint with `products[]=claude-tag`.